**I never know what to put in an MCP tool's description beyond one line. Is there a worked sample I can learn from?**

The TypeScript SDK v2 example in Anthropic's mcp-builder skill has one. After a one-line summary, the description of its `example_search_users` tool does three more things. It explains pagination: when more matches exist, the result gives `next_offset`, and the caller calls again with that offset. It gives examples that map natural-language requests to arguments, such as `"Find people on the marketing team" -> query="marketing"`. It ends by naming the alternative tool: "Use example_get_user instead when you already have a user ID."

The second tool points back the other way. The `example_get_user` description reads: "Get one Example user by ID. Use example_search_users to find IDs."